**Letting any US region handle requests from Python**

A Python service that should use any United States region, rather than a single named one, needs the `us` multi-region endpoint of Claude Models on Google Cloud (Google managed). Setting `region` to `"us"` and handing it to the `AnthropicVertex` constructor together with the Google Cloud project ID selects it. Writing `"eu"` in the same place gives the European Union counterpart.

```python
from anthropic import AnthropicVertex

project_id = "MY_PROJECT_ID"
region = "us"

client = AnthropicVertex(project_id=project_id, region=region)
```